When a security sign-off disappears at a used camera marketplace, the follow-up depends on the cause. If a colleague removed it, the team asks that colleague why. If it ended by itself, the team looks at the control.

The Activity Feed of Claude's Compliance API separates the two cases. An `org_security_control_attestation_updated` activity describes a change to an attestation, the value recorded for a control on the Security posture page, and two `action` values mark an ending:

| `action` | Cause | `actor` type | `status` |
| --- | --- | --- | --- |
| `cleared` | A person cleared it | `user_actor` | Absent |
| `lapsed` | It ended automatically | `system_actor` | The value that ended |

A `cleared` activity has no `review_date` either. To name the value that was removed by hand, read `previous_status`, the value before the change. Not every change that could end an attestation produces a `lapsed` activity.